Beatriz's team already has a shared module that produces Google access tokens for every service they run. She is adding Claude to a TypeScript service and wants it to draw from that module rather than find credentials some other way.

In `@anthropic-ai/google-cloud-sdk`, the SDK for Claude Models on Google Cloud (Anthropic managed), the `AnthropicGoogleCloud` client accepts a `bearerTokenProvider` for developers who mint Google access tokens themselves. It is a function that returns the token:

```ts
const client = new AnthropicGoogleCloud({
  project: 'my-gcp-project',
  workspaceId: 'wrkspc_...',
  bearerTokenProvider: async () => myTokenSource.getAccessToken(),
});
```

Here `myTokenSource` stands for her team's module. The client invokes the provider on every request. It also outranks the other sources: `googleAuth`, `authClient` and Application Default Credentials are passed over when a provider is present.